Forty seconds into a pause for a slow tax calculation, a bookkeeping app's user asks a new question.

With async tools on the Claude API, that pause is a held wait call: Claude called `wait`, and the app hasn't answered yet. The app should stop holding and answer now. The user's text goes last in the same `user` message, after any late results (outputs of earlier slow calls). If a call stays running, Anthropic recommends appending a space and a fixed text to the answer's `content`:

```json
{
  "type": "tool_result",
  "tool_use_id": "toolu_02",
  "content": "No news. The wait ended after 40 seconds. If a message from the user follows that you have not answered and it needs a tool call, make that call now. Otherwise write your reply in a response with no call, even if you can only say that the work is still running. Do not call wait in that response."
}
```